An appliance maker's support agent ships replacement compressors, and its shipping tool takes a free-text street address from Claude. A planted line in a customer email could send an expensive part somewhere else.

The agent uses async tools on the Claude Messages API, answering slow warranty checks with `status: "running"` and sending results later, while other tool output keeps flowing in. For a risky step, the application should take the values from its own records. The tool takes an ID and looks up the payee, address or URL, or it checks the value against a list that the application keeps. Such a value is never used straight from Claude's call.

In Python, the function behind the tool changes to this:

```python
def ship_part(order_id):
    address = orders[order_id].address  # the company's own record
    return create_shipment(order_id, address)
```

`orders` and `create_shipment` are the company's own code, so Claude supplies nothing but the ID.